**Checking the length of a draft without leaving the app**

A grant writer asks Claude in Cowork to draft a 500-word project summary as a Markdown file. Her routine was to paste the text into a word processor just to count the words.

Two Cowork changes in Claude Desktop v1.21459.0 (2026-07-14) cover this. First, Markdown files that Claude delivers were changed to open in the document editor instead of a plain-text preview, without flashing the old viewer first. Second, each document bar above the composer, the box where you type messages, gained a live word count and a copy button. She opens the delivered summary in the document editor, checks the count on its document bar against her 500-word limit, and uses the copy button on that bar when she needs the text for the application.